**Comparing classifiers on evidence**

A single accuracy figure says how often a ticket classifier is right, but it does not say which categories cause the errors. To get both views, and to compare classification approaches empirically, the Claude Cookbook guide "Classification with Claude" (May 19, 2024) creates its measurement tools first and its classifiers afterward. A developer testing several ways of sorting insurance support tickets with Claude can run each through the same Python functions, `evaluate` for scoring and `plot_confusion_matrix` for visualizing mix-ups. The guide calls this pair its evaluation framework.